**Framing a QuickDesign image so the face stays faithful**

When a face must match its reference closely, framing matters. The QuickDesign skill (GitHub repository anthropics/claude-plugins-community) advises choosing a selfie or half-body composition in that situation, because face details can drift once the shot widens to show the full body. It files this under "Identity drift on full-body shots" and says tight selfie crops are the greatest strength of its default image-edit model, Nano Banana 2 (Gemini 2.5 Flash Image).